When no logo has been supplied for a pitch deck, Claude is meant to flag the gap to the user; when one exists in the task files, that file is the one to use. Leftover `[brackets]` from the template call for a search that replaces all such placeholders, and arrows typed as characters (→, ⟹) should become PowerPoint shape objects instead. All three fixes are rows in the Common Failures table of Anthropic's pitch-deck skill, found in the financial-services repository's Pitch Agent plugin.